**True or false: four beliefs about Workload Identity Federation failures**

These statements concern Workload Identity Federation (WIF), through which the Anthropic SDKs obtain a short-lived token by sending an identity provider's JWT to `POST /v1/oauth/token`.

**"Every failed exchange shows up in the authentication history."** False. The Claude Console's history has nothing for requests rejected with `400 invalid_request_error`, which are refused before the rule's organization is confirmed. Their response messages state the problem directly. A `401` can lack an entry too, and that usually means the `federation_rule_id` was not recognized.

**"Once the federation variables are set, the SDK federates."** False. `ANTHROPIC_API_KEY` or `ANTHROPIC_AUTH_TOKEN`, if set, wins precedence, and the SDK authenticates with that credential instead. Unsetting the key or token variable lets federation take effect.

**"A wrong token path may go unnoticed until the first request."** True. The file named by `ANTHROPIC_IDENTITY_TOKEN_FILE` is opened lazily, when the exchange takes place, so a nonexistent path raises a file-not-found error at that moment. Check the mount of the projected-token volume and compare it with the configured path.

**"Signing key problems have one fix for all issuers."** False. The symptom is shared: a failed fetch of the JSON Web Key Set (JWKS), a stale JWKS, and a JWT signed with a key outside the JWKS all return `401 authentication_error`. The remedy follows the issuer's JWKS mode. An `inline` issuer has to be updated with the rotated keys. For `discovery` and `explicit_url` issuers, confirm that the JWKS endpoint can be reached on port 443.